Wen charts how big her coding agent's conversation gets on each turn. The line drops sharply now and then, although she has enabled nothing that removes or summarizes history.

The dips come from what she is plotting. In a Claude API response, `usage.input_tokens` excludes cached tokens, so a cache hit looks like a smaller context. The total context size of a request is the sum of uncached, cache-read and cache-created tokens. The Claude Cookbook context engineering notebook computes it this way with the Python SDK, counting missing values as 0:

```python
u = response.usage
total_in = (
    u.input_tokens
    + (getattr(u, "cache_read_input_tokens", None) or 0)
    + (getattr(u, "cache_creation_input_tokens", None) or 0)
)
```

Plotting `total_in` per turn removes the dips that are only cache hits, so Wen no longer mistakes them for the effect of context management such as compaction or tool-result clearing.